**Q: What did Anthropic ship for long API conversations at the start of September 2026?**

On September 1, 2026, Anthropic's Claude changelog announced three API betas that give long conversations more control. The first is per-message effort: a system message carrying `output_config.effort` inside `messages` changes effort for later turns while preserving the prompt cache. The second is turn-scoped system messages, where setting `clear_at` to `next_user_message` makes a system message render for the current turn only. The third is progress notes from thinking, turned on by setting `thinking.display` to `updates`, which returns the short notes Claude writes between tool calls. All three were announced as betas, and each has its own header.